An ordinary `ant auth login` in Anthropic's `ant` CLI requests a default set of OAuth scopes for the Claude API, and privileged scopes are not part of it. `org:admin`, the scope for organization-administration endpoints, is one such scope and has to be requested explicitly at login. To see what the active token carries, run:

```sh
ant auth status
```